**Troubleshooting: a Claude beta feature behaves differently, runs unevenly or has disappeared**

This entry applies to Claude features labeled beta or research preview, the two labels Anthropic uses for features offered before general availability.

*Symptom: the feature works differently than it did before.*
Change is expected for these features. Anthropic iterates on them according to how they are used and what it hears from the people using them, so the experience may shift over time.

*Symptom: the feature seems less dependable than the rest of Claude.*
Performance and reliability may vary under either label. Beta and research preview features have not gone through the same level of polish as generally available features.

*Symptom: a colleague has the feature and you cannot find it.*
Compare plans first. Availability of beta and research preview features varies by plan, and the Claude Help Center article for the individual feature confirms which plans support it.

*Symptom: the feature is gone.*
It may have been removed. Not every beta or research preview feature graduates into a permanent part of Claude, and Anthropic sometimes removes the ones that don't work out.

*Where to report what you saw.*
Anthropic's Support team accepts feedback on beta and research preview features, and that feedback helps inform Anthropic's decisions about them.